Two kinds of loss can affect raw API body capture (`rawApiBodies`) in a third-party (3P) deployment of Claude Desktop. When a request body is truncated, the newest messages are the part that disappears. When an export exceeds the collector's request size limit, the collector rejects it and all of its events are gone. Guard against the second by sizing the collector's limit to a few times the longest body. Guard against the first by choosing a length slightly above the longest body, rather than the highest allowed value, for `otlpAttrMaxChars`, a key added in version 2.31226.0.